# Five mistaken assumptions about schema enforcement failures in Claude

Models later than Claude 5.5 can end a response with `schema_enforcement_failed` when structured output doesn't match its JSON schema. These beliefs about it lead to bugs.

**"The SDK will retry for me."** The Claude SDK doesn't retry at this stop reason. The application sends the request again itself, and on a message thread it does so in a new create request.

**"My request must be malformed."** The request is valid, which is why a second attempt can succeed. That attempt can repeat work, though: server tools might have run the first time and can run again.

**"The tool runner executes whatever calls are left."** In Python and TypeScript, the SDK's tool runner doesn't run the calls that stay in the response, with some exceptions. With an output format set, it can raise the same error as `client.messages.parse()`: `pydantic.ValidationError` in Python, `AnthropicError` in TypeScript.

**"It's too rare to reproduce."** A short prompt plus this raw schema triggers it on a model that returns the stop reason:

```json
{"type": "object", "properties": {"next": {"$ref": "#"}}, "required": ["next"], "additionalProperties": false}
```

Each object needs another inside it, so nothing can match. Keep `max_tokens` at 1,024 or higher so that the request doesn't end at the limit first. The API accepts this schema although recursive schemas aren't supported, so it should never be used outside the test.

**"Passing that test proves full coverage."** The test returns `content` that is empty or contains only thinking, streamed or not. It says nothing about JSON that is cut short or about strict tool calls, and it is billed like a normal request.